Reported value, recalculated value, match or mismatch: that three-part comparison, repeated for each claim, is the output to request when asking Claude in Claude.ai to verify a paper against its raw data. To make the comparison complete, the prompt names the statistics to collect, namely all p-values, means, standard errors, sample sizes and test results, and tells Claude to run each analysis itself using the uploaded data.